# Questions and Answers: Multi-Turn Tool Use in the Beta Messages API

These questions concern the beta Messages API (`POST /v1/messages`).

**How does a request use MCP servers?**
List them in `mcp_servers`, up to 20 per request. An entry consists of `type: "url"`, a `name` and a `url`. It may add an `authorization_token` and a `tool_configuration`, whose optional fields are `allowed_tools` (an array of strings) and `enabled` (a boolean).

```json
{
  "mcp_servers": [
    {
      "type": "url",
      "name": "tickets",
      "url": "https://mcp.example.com/tickets",
      "authorization_token": "<token>"
    }
  ],
  "tool_choice": {"type": "auto", "disable_parallel_tool_use": true},
  "stop_sequences": ["END_OF_REPORT"]
}
```

**Who decides whether a tool is called?**
`tool_choice` sets that. The model can use one specific tool, use any available tool, decide by itself or use no tools. The `auto` type leaves the decision to the model. Its optional `disable_parallel_tool_use` boolean defaults to `false`, and `true` limits the model to at most one tool use.

**Must the whole history be resent on each turn?**
Not with `thread`, which uses server-held conversation state called a Thread. `{"type": "create"}` asks the server to keep the state under the response's `id`. A later request with `{"type": "continue", "previous_message_id": "<that id>"}` resumes from that response and carries only the new turn's messages. Responses keep their usual shape.

**Can generation halt at a marker in the text?**
Yes. `stop_sequences` is an array of custom strings. If the model encounters `END_OF_REPORT` in the example above, `stop_reason` is `"stop_sequence"` and `stop_sequence` holds the matched string. Natural completion gives `"end_turn"`.